The new version of projects was rolling out in stages, according to Anthropic's announcement of September 17, 2026. Claude Code came first, with a beta for select Pro and Max Claude Code users. Anthropic said that chat, Cowork, Team, and Enterprise would follow Claude Code in receiving the redesigned projects.